**Scope of the "stronger model at lower effort" finding**

The "stronger model at lower effort" pattern says that a more capable Claude model at a low effort setting is frequently the cheapest configuration. It has limits: the measurements were taken at list prices, on ordinary-sized tasks, and the result depends on the benchmark. A cost-reduction search should test the pattern on the application's own eval instead of taking it as given.